# Post-Incident Review: A Configuration Layer That Wrapped Everything in `JsonValue`

**Summary.** A team refactored its Anthropic Java SDK wrapper so that every configured setting reached the `MessageCreateParams` builder as a `JsonValue`, the SDK's raw JSON type in `com.anthropic.core`. Messages calls to the Claude API then threw `AnthropicInvalidDataException`.

**Why the idea looked sound.** `JsonValue.from(...)` is the most straightforward way to make such a value, and it covers every primitive: `null` yields a JSON null, `true` a boolean, `42` a number, and `"Hello World!"` a string. The team also knew this pattern, which gives a documented JSON body parameter a value that isn't documented or supported, here a string where a list is documented:

```java
MessageCreateParams params = MessageCreateParams.builder()
    .maxTokens(1024L)
    .addUserMessage("Hello, Claude")
    .model(Model.CLAUDE_OPUS_5_6)
    .stopSequences(JsonValue.from("STOP"))
    .build();
```

**Cause.** The pattern has three exclusions on a Messages request: `model`, `maxTokens`, and a non-null `thinking` value. The SDK reads those before anything is sent, so a `JsonValue` in any of them makes `create()` throw `AnthropicInvalidDataException`, and `createStreaming()` behaves identically.

**Rejected fix.** One engineer suggested dropping `model` or `maxTokens` with `JsonMissing.of()` whenever configuration had no entry. Omitting either parameter also causes both methods to throw an exception.

**Adopted fix.**

- `maxTokens` is passed as a typed value such as `1024L`.
- `model` uses the `Model` class. It is enum-like, so it has no builder and no `toBuilder()`. The wrapper picks a constant such as `Model.CLAUDE_OPUS_5_6`, or calls `of()` for a value lacking a constant. Unions likewise have neither and are created through static methods such as `ContentBlockParam.ofText()`.
- A non-null `thinking` value is never supplied as a `JsonValue`.